Ads, product videos and social posts "sized for every placement" can start from a description of a product and its audience, Runway says in its Claude Marketplace listing. The user supplies that description as the brief. Finding the angle comes first and building the pieces follows, and both steps are carried out by Runway Agent, which is powered by Claude.